Priya tests a web shop with Claude Code and an MCP server named `puppeteer`. She wants page navigation approved in advance, while the server's other tools stay outside that approval.

Claude Code permission rules can name either a whole MCP server or a single tool. The form `mcp__<server>__*` matches every tool from a server, and the full name `mcp__<server>__<tool>` matches one tool. For her server, `mcp__puppeteer` and `mcp__puppeteer__*` both cover all of its tools, which is wider than she wants. She writes the full name in her settings instead:

```json
{
  "permissions": {
    "allow": ["mcp__puppeteer__puppeteer_navigate"]
  }
}
```

That rule matches only the `puppeteer_navigate` tool provided by the `puppeteer` server. If she later decides to approve the whole server, she can replace the entry with `mcp__puppeteer__*`.